Nothing is reachable until you list it: self-hosted Claude Managed Agents begins with an empty set of permitted Model Context Protocol (MCP) hosts and contacts no host outside that set. This set is the allowlist. Because the self-hosted server sits within your organization's network and connects from there, agents can use internal tools on allowed hosts with no MCP tunnel involved.